A network engineer runs a gateway inside her company's network and wants the certificate authority that signs its server certificate recorded in code, next to the tunnel it serves. The Anthropic Terraform provider, which is in public beta, covers this with the `anthropic_beta_tunnel_certificate` resource. It manages a CA (certificate authority) certificate attached to a tunnel.

One rule decides which certificate she registers: the server certificate of the gateway in her network must chain to the CA certificate. So she supplies the CA's PEM, the one that her gateway's certificate chains to.

```terraform
resource "anthropic_beta_tunnel_certificate" "example_beta_tunnel_certificate" {
  tunnel_id          = anthropic_beta_tunnel.example_beta_tunnel.id
  ca_certificate_pem = var.tunnel_ca_pem
}
```

Here `tunnel_id` names the tunnel and `ca_certificate_pem` carries the CA certificate itself.